To try a different model on one batch of product blurbs, a candle maker's developer has been editing the saved assistant, running the batch and editing it back. Twice he forgot the last step.

In Claude Managed Agents (beta), the saved configuration is called an agent, and one session can depart from it without changing it. Five fields can be overridden for a single session: `model`, `system`, `tools`, `mcp_servers` and `skills`.

One warning applies to `model`. The override replaces the agent's whole `model` object, so the agent's `effort` is not carried over. If the blurb agent runs `claude-opus-5-6` at `high` effort and the trial should use `claude-opus-5-5` at that level too, the override's `model` object has to state it:

```json
{"id": "claude-opus-5-5", "effort": "high"}
```